Intake notes at a veterinary clinic arrive as free text, and the clinic's Node service needs them as tidy records. The record shape already exists as JSON, and the developer would rather not add Zod just to restate it. Structured outputs on the Claude API make Claude's response follow a JSON schema. The TypeScript SDK accepts a plain one through `jsonSchemaOutputFormat()`, with no Zod installation. Import it from `@anthropic-ai/sdk/helpers/json-schema` and give its result to `client.messages.parse()` as `output_config.format`. The API returns a response that conforms to the schema.

```typescript
import { jsonSchemaOutputFormat } from "@anthropic-ai/sdk/helpers/json-schema";

const client = new Anthropic();

const response = await client.messages.parse({
  model: "claude-opus-5-6",
  max_tokens: 1024,
  messages: [{ role: "user", content: "Extract the intake details: Biscuit, a beagle, is limping." }],
  output_config: {
    format: jsonSchemaOutputFormat({
      type: "object",
      properties: { pet: { type: "string" }, symptom: { type: "string" } },
      required: ["pet", "symptom"],
      additionalProperties: false
    } as const)
  }
});
console.log(response.parsed_output);
```